Before committing to a freelancer, a client may want to see ratings, read reviews, and look through the gigs and pricing on offer. Those checks, along with a search for talent by either skill or project type, are available from a conversation with Claude through Fiverr's MCP, an integration in the Claude marketplace for finding and hiring freelancers.